Tomás keeps the books for a family catering business and has been asked to budget for an AI assistant next year. He needs to know how many options there are and whether a listed price is what the business will actually pay.

For Claude, Anthropic's AI assistant, the claude.com homepage names six pricing plans: Free, Pro, Max, Ultra, Team, and Enterprise. Two conditions come with them. The prices shown don't include applicable tax, so a displayed figure may not be the final amount. Prices and plans are also subject to change at Anthropic's discretion.

Tomás therefore lists all six plans in his spreadsheet, adds a separate line for any applicable tax, and notes beside the total that Anthropic can change both the prices and the plans.